Does tracking how much a team uses its coding assistant change what may be kept? A developer on a parking-payment app raises this in a pull request that documents the team's Claude Code setup. The organization has an arrangement under which prompts aren't stored, and a teammate has proposed switching on the logging of usage numbers.

It does change things for one category of data. Claude Code is eligible for zero data retention (ZDR), which prevents prompts and responses from being stored at rest after the API response is returned, except where needed to comply with law or combat misuse. When metrics logging is enabled in Claude Code, though, productivity data such as usage statistics is exempted from ZDR and may be retained.

If the team turns metrics logging on, the setup document should state that exception next to its ZDR statement.